**I assumed that removing the wait tool means scrubbing every old wait call out of the history. Do I really have to?**

No. In the Claude Messages API, earlier wait calls and their results can stay in `messages` after you turn async calls into ordinary calls (one final result each) and remove the wait tool from `tools`.

What has to go is any `tool_addition` or `tool_removal` block that refers to the wait tool. Those blocks make mid-conversation tool changes, adding or withdrawing a tool partway through. Search the conversation for both block types and remove the ones that point to `wait`.

Remove the wait tool only if the fix for your error calls for it. It is a conditional last step of the conversion, and removing it invalidates the prompt cache from the start.